Which list of changes has the final word when a Python project moves its Claude API SDK from 0.x to 1.x? Checklists and walkthroughs help organize the work, but only one change list is authoritative, and it overrides the others wherever they differ. It is kept in the repository of the `anthropic` Python SDK under the name `MIGRATION.md`.